`chatSessionRetentionDays`, `coworkSessionRetentionDays`, and `codeSessionRetentionDays` are organization-set retention settings that Claude Desktop v1.52386.0 (2026-09-10) added for third-party (3P) deployments. Each deletes idle Chat, Cowork, or Code sessions respectively from the device, along with their files, after the set number of days (1 to 3650) without activity. An unset value deletes nothing. `sessionRetentionHold` acts as a legal hold, suspending all automatic deletion for the users it is set for. Projects, Spaces, and memory stay, and a Code session's uncommitted work stays on disk.